**A password or key was shipped inside an organization plugin**

When a credential ends up in a plugin distributed through a Claude organization marketplace (Team or Enterprise plan), the first step is to change the password or key, because someone may have copied it already. Cleanup comes second. A new upload without the file leaves the old content in place, as does a revert, since all versions are retained in the plugin's version history. Deleting the whole plugin and then adding it back is what clears the file.